**Why beta Files and Skills responses changed shape after a Java SDK upgrade**

A Java application whose beta file or skill calls suddenly matched the output of `client.files()` and `client.skills()` had picked up release 2.59.0 of the Anthropic Java SDK, dated 2026-08-27. That release dropped two header pins, `files-api-2025-04-14` and `skills-2025-10-02`, from `client.beta().files()` and `client.beta().skills()`, so both returned generally available (GA) shapes under `Beta`-prefixed class names. The older beta shapes did not disappear from the API: a raw HTTP request carrying either header continued to get them.